The staging copy of a library's book-recommendation kiosk rejects every request with `Invalid API key`. Its developer pasted the key from an old chat message and suspects that a few characters went missing, but he cannot remember where the original is displayed.

With Claude in Microsoft Foundry, an `Invalid API key` or `401 Unauthorized` error calls for verifying that the API key is correct. The key is shown in the Foundry portal: open **Build** > **Models**, select the deployment, and look at its **Details** tab. He can compare that value with the one in the kiosk's configuration and replace it if they differ. An application that authenticates with Microsoft Entra ID instead of a key has a different check for the same error, which is confirming that its access token is valid and hasn't expired.